A developer who wants Claude to understand a project's code, suggest refactorings and navigate the codebase can find a plugin for that purpose in the Claude plugin marketplace. The plugin takes the form of an MCP (Model Context Protocol) server that performs semantic code analysis, and it relies on Language Server Protocol integration to do this work. It is called Serena.